**ZoomVideoSDK.WPF: strengths noted in review**

ZoomVideoSDK.WPF is the C# WPF sample assessed in the Zoom plugin's "UI Integration Guide for Zoom Video SDK Windows". The review credits it on five points. Dispatcher thread safety comes from `CheckAccess()` plus `BeginInvoke`. `BitmapImage.Freeze()` provides cross-thread safety for WPF. Frame rate is throttled with a 30fps limit. When the window closes, `OnClosed` runs `LeaveSession` plus `Cleanup`. Lastly, `BitmapCacheOption.OnLoad` gives proper stream handling.